**Decision guide: where to put `CacheControl` in a C# Claude API request**

In Anthropic's C# SDK, prompt caching is requested through a property called `CacheControl`. Deciding how to use it involves three questions.

*Which object carries the setting?* It is available in more than one place:

- On a system prompt block. Choose this when the content is a long system prompt: give `System` a `List<TextBlockParam>` and set `CacheControl` on the block.
- On a tool definition, through `Tool.CacheControl`.
- On the request as a whole, through the top-level `MessageCreateParams.CacheControl`.

The system prompt case looks like this, with `Type = "ephemeral"` supplied automatically by `CacheControlEphemeral`:

```csharp
System = new List<TextBlockParam> {
    new() {
        Text = longSystemPrompt,
        CacheControl = new CacheControlEphemeral(),
    },
},
```

*Should a time to live be named?* `Ttl` is optional on `CacheControlEphemeral`. If you want to state one, the choices are `Ttl.Ttl5m` and `Ttl.Ttl1h`, written as in `new() { Ttl = Ttl.Ttl1h }`.

*How will you know the choice worked?* Look at the usage data that comes back with the message. Cache hits are checked with `response.Usage.CacheReadInputTokens` together with `response.Usage.CacheCreationInputTokens`. Logging both while trying out a placement lets you compare one option with another.